A junior analyst on a federal security team has read that Anthropic's models can help find flaws in code, and she would like her team to try them. She doesn't manage the team's cloud account and isn't sure who should make the request.

The request belongs to whoever owns or administers the account. Under Anthropic's announcement of November 30, 2026, account owners and admins can apply through Anthropic's Cyber Verification Program (CVP) to give their security teams access to Claude models for cyber defense in AWS GovCloud (US).

Her next step is to ask her account owner or admin to apply. CVP covers Claude Mythos 5.2, Claude Opus 5.5 and Claude Sonnet 5.5, all used through Amazon Bedrock. Claude Mythos 5.2 carries additional eligibility requirements, and not every applicant will qualify.